# File Reference: What the Flashcards Skill Reads and Writes

`/law-student:flashcards` belongs to the `law-student` plugin in Anthropic's GitHub repository anthropics/claude-for-legal. It creates and drills cards for black-letter memorization, with Leitner-style buckets (groups that track recall), self-assessed drilling and markdown storage organized by subject. Four files matter to it, all under `~/.claude/plugins/config/claude-for-legal/law-student/`.

## `CLAUDE.md`
This file is loaded first. It tells the skill the student's current classes, weak subjects and outline locations. In `--generate` mode, the student can point to the existing outline recorded here instead of giving an outline path or notes.

## `flashcards/[subject]/cards.md`
This is the deck for one subject. When it already exists, the skill loads it so that new cards extend the deck incrementally, alongside any outline path, notes or casebook excerpt the user provides. The `--generate` mode writes here after taking a subject (class name or topic), the material to work from and an optional count target, which defaults to 10-20 cards per session.

## `study-plan.yaml`
The `--session <n>` mode, a focused run of N cards, appends its results to the `session_history` list in this file when the session ends. An entry has eight fields:

| Field | Example value |
|---|---|
| `date` | `2026-05-08` |
| `subject` | `Contracts` |
| `type` | `flashcards` |
| `n_cards` | `5` |
| `right` | `3` |
| `partial` | `1` |
| `wrong` | `1` |
| `stuck_topics` | `[parol-evidence-rule]` |

## `session-history.yaml`
This is the fallback. A student who has no `study-plan.yaml` gets the session results written to `~/.claude/plugins/config/claude-for-legal/law-student/session-history.yaml` instead.